**Troubleshooting: finding the missing message in an MCP integration with Claude**

An application that uses the Model Context Protocol (MCP) reaches tools through an MCP client, which exchanges message types defined in the MCP specification with an MCP server. The main ones come in two pairs, `ListToolsRequest`/`ListToolsResult` and `CallToolRequest`/`CallToolResult`. When a question that needs a tool goes unanswered, check each pair in order.

**Symptom: the request to Claude contains the user's query but no tools.**

Check the order of operations. Tool discovery belongs between the user's query and the request to Claude. Your application's server should first ask the MCP client for the available tools. The client then sends a `ListToolsRequest`, which asks the MCP server what tools it provides, and the MCP server replies with a `ListToolsResult` holding the list. Confirm that this exchange took place and that your server sent the tools to Claude along with the query.

**Symptom: the tools were listed and Claude chose one, but nothing ran.**

A `ListToolsRequest` returns a list of tools, and running one takes a different message. Your server has to ask the MCP client to run the tool Claude specified. The client then sends a `CallToolRequest`, asking the MCP server to run that specific tool with given arguments. Confirm that the request was sent and that a `CallToolResult` came back with the results.